**Q: Quickstarts, Cookbook... both sound like "example code for Claude" to me. Does it matter which one I open?**

It does, since they answer different needs. Quickstarts, at https://github.com/anthropics/claude-quickstarts, are deployable applications built with the Claude API. The Claude Cookbook, at https://platform.claude.com/cookbook, contains replicable code samples and implementations, meaning code you can reproduce yourself.

A quick way to decide is to ask what you want to end up with. If the answer is an application you can deploy, open the Quickstarts repository on GitHub. If the answer is a sample or implementation to replicate in your own work, go to the Cookbook. Both are among the learning resources for Claude Platform.